**Canto at the time of its CEO's interview, compared with where it was heading**

Canto, a digital asset management company founded in 1990, runs its own agents on Claude. CEO Wain Kellum told Anthropic in a "Voice of the CEO" interview that the effort was midstream. Several of his answers pair a current state with an intended one.

| Area | Position Kellum described | Direction Kellum described |
|---|---|---|
| Product | Software that thousands of organizations use to get things done | Software that customers simply tell what they want, with many tasks completed without anyone ever asking |
| Profit | 5 points of cash EBITDA already added in 2026 | Meaningfully more expected the next year, with continued top-line growth |
| Hosting of mission-critical agents | A search for better ways to host and operate them | Something better than running them on Canto's own cloud infrastructure and managing them itself |
| AI-assisted areas | In operation | Continuing to get better and more autonomous |
| People | Team members at every level had become builders | Everyone taught to be a better builder, so they can future-proof themselves |

EBITDA stands for earnings before interest, taxes, depreciation, and amortization. The right-hand column records aims and expectations that Kellum stated, not results that Canto had reached.

Kellum summarized the double change in one sentence: "We're rebuilding how we operate and rewriting what we sell at the same time." The destination, which he called the north star, is an agentic operating model that gives customers an extraordinary experience and generates more than enough to fund what Canto builds next. On the people side, he said he believes Canto owes its employees preparation to thrive in this new era of work.